# Troubleshooting: beta Skills code misbehaves after upgrading the Anthropic Ruby SDK to 1.67.0

**Symptom.** Ruby code that calls `client.beta.skills` refers to classes that no longer exist, or it deletes more than expected.

**Cause.** Version 1.67.0 (2026-08-27) of anthropic-sdk-ruby stopped sending the dated headers `skills-2025-10-02` and `files-api-2025-04-14` from `client.beta.skills` and `client.beta.files`. Both resources began returning the same shapes as the generally available `client.skills` and `client.files`, with `Beta`-prefixed model classes under `Anthropic::Beta`. A raw HTTP request that still carries one of those headers keeps getting the older beta shape, so a hand-built request and an SDK call can disagree.

**Checks, in order of risk:**

1. *A Skill disappeared along with its versions.* Before 1.67.0, `client.beta.skills.delete(skill_id)` refused while any version existed. The release changed it to remove the Skill and every version together, so code that relied on the refusal as a guard lost that guard. The return type moved from `Anthropic::Models::Beta::SkillDeleteResponse` to `Anthropic::Beta::BetaDeletedSkill`.
2. *`BetaSkill` holds the wrong thing.* The name was reassigned. The container skill reference in beta Messages (`skill_id`, `type`, `version`) became `Anthropic::Beta::BetaContainerSkill`. `Anthropic::Beta::BetaSkill` became the Skill object that `create`, `retrieve` and `list` return, in place of `SkillCreateResponse`, `SkillRetrieveResponse` and `SkillListResponse`.
3. *A skill version has no timestamp.* The `Version*Response` classes gave way to `Anthropic::Beta::Skills::BetaSkillVersion` and `BetaDeletedSkillVersion`. The Unix-timestamp `version` attribute was removed, and a version is addressed by its `id`, which starts with `skver_`.